**`name`, `input` and `id` on a tool call**

`name`, `input` and `id` are the three fields that Anthropic's Python support chatbot takes from a `tool_use` block, the content block through which a Claude API response requests a tool. They hold the tool's name, its arguments and the identifier of the call. The chatbot reads them only after confirming that the final block of the response has that type:

```python
if response_message.content[-1].type == "tool_use":
    tool_use = response_message.content[-1]
    func_name = tool_use.name
    func_params = tool_use.input
    tool_use_id = tool_use.id
```